Multiple shipments or deliveries change how a goods contract claim gets charted. If the contract calls for delivery in separate lots, the chart defaults to installment-contract framing under § 2-612 of the U.C.C. (Uniform Commercial Code), and the signer receives a flag asking them to confirm that this characterization fits the contract's delivery structure. The reason given is that § 2-612 governs such contracts and its analysis is materially different from single-delivery breach. Claude follows this default under the `claim-chart` skill of the litigation-legal plugin in Anthropic's claude-for-legal repository.